A latency lever is a change made to shorten the wait in a Claude API application, and none of them is free. Prompt caching can yield a gain in seconds that is too small to see. A display setting can delay the first text. A change to an agent's loop can move seconds in either direction, making the task shorter or longer.